Workspaces remain tied to your own bucket until someone explicitly takes them off it. For an organization on Claude Models on Google Cloud (Anthropic managed) that is closing down, two actions look final but leave the attachment in place: deleting the project and canceling the subscription. Both belong after the procedure to stop using the bucket. That procedure is part of customer-owned storage, which holds Sealed Safety Data in your cloud account under the Enterprise Frontier Safeguards (EFS) beta. Its steps have a fixed sequence, and data can be lost if you don't keep to it.